The CTO of a document-processing company has watched his engineers turn on prompt caching, move overnight jobs to the Batch API and sweep model tiers against their eval. The Claude API bill fell, then settled at a large amount that barely changes from month to month. He asks the team which setting to try next.

At this point the next step may be a conversation instead of a code change. Some pricing is commercial and isn't set by any request parameter, with committed-use discounts as one example. Customers whose steady-state Claude API spend is material should talk to their Anthropic account team about it. Steady-state spend here means the ongoing level of the bill in normal operation.

The Claude Cookbook guide "Cost Optimization on the Claude API" leaves commercial pricing out of scope, so the engineers will not find it among that guide's levers.